A Message Batch is fixed once it has been submitted to the Message Batches API, and its contents cannot be modified afterward. The way to change anything is to cancel the current batch and then submit a new one with the corrections. Developers should allow for a delay, because a cancellation might not take effect right away.